# How Claude's memory tool carries learning between conversations

An agent ordinarily loses what it worked out in one conversation when the next begins. Claude's memory tool (`memory_20250818`) addresses this with a file-based store under the `/memories` directory, implemented on the client side. Those files persist when a completely new conversation starts with a fresh `messages` list, so Claude can apply a pattern that it learned earlier. This is called cross-conversation learning.

The Python tutorial "Memory & context management with Claude Sonnet 4.6" in the Claude Cookbook, published May 22, 2025, demonstrates the idea with two code review sessions.

**Session 1: learning.** The first session showed the basic cycle in three steps. Claude Sonnet 4.6 checked its memory, which was empty because this was the first run. It then identified a race condition in a multi-threaded web scraper, meaning that several threads modified shared state without synchronization. The lines it flagged were these:

```python
if "error" in result:
    self.failed_urls.append(result["url"])
else:
    self.results.append(result)
```

Finally, Claude stored the concurrency pattern in memory for future reference.

**Session 2: applying.** The second conversation contained none of the first one's messages. The code under review was also different: an asyncio API client in `memory_demo/sample_code/api_client_v1.py`, built on coroutines instead of threads. Claude Sonnet 4.6 read its saved notes and flagged the same class of problem, shared mutable state, this time in `self.responses` and `self.error_count`.

Message history did not connect the two sessions. The link between them was the file `/memories/review.md`, which was still there when the second conversation began.